**Contextual retrieval: an example snippet**

Contextual retrieval asks Claude to write a short snippet that places a chunk, one piece of a split document, within the whole. Suppose the chunk is the software engineering part of a report and it mentions a 2023 incident. A possible snippet would say that the text belongs to a larger report about a cross-discipline group. It would add that the incident ID mentioned there also appears in the report's Cybersecurity Analysis part.